**Decision guide: which route adds an MCP server to Claude Code?**

A scope is the level at which Claude Code holds an MCP server's entry. The right route depends on who needs the server and on your organization's managed settings, the settings an administrator deploys.

**You're adding the server yourself.** Use `claude mcp add` or `claude mcp add-json`. The scopes they can write are `local`, `user`, and `project`. Leaving out `--scope` gives you `local`.

**Every user in the organization needs the server.** Add it to `managedMcpServers` in the managed settings you deploy. Passing `--scope managed` doesn't work and fails with `Cannot add MCP server to scope: managed`. The managed scope holds the servers from `managedMcpServers`, and Claude Code reads those from managed settings only.

**Managed settings restrict MCP servers to plugins.** This applies when `strictPluginOnlyCustomization` is `true` or is a list that includes `mcp`. Claude Code then doesn't load servers from `~/.claude.json` or `.mcp.json`, and both add commands exit with code 1:

```text
Cannot add MCP server: your organization's managed settings allow only MCP servers that plugins provide. Install a plugin that provides this server, or ask your administrator to make it available.
```

Before v2.1.284, the commands saved the server and reported success, but it never loaded. Your options under this restriction are:

| Situation | Route |
| :- | :- |
| A plugin already provides the server | Install that plugin |
| You need the administrator to supply it | Ask for distribution in a plugin |
| It's a remote HTTP or SSE server | The administrator can also provide it through `managedMcpServers` |